**May an agent fetch a URL from a user message?**

Whether web_fetch may fetch URLs written in the text of user messages is a two-way setting: `all` or `none`, each a variant with nothing nested inside. There is no partial form. That differs from the setting for web_search and web_fetch results, `server_tool_results`, where `except` and `only` variants list particular tools. In Terraform, the Anthropic provider's `anthropic_beta_agents` data source reports the user-message setting in the read-only block named `user_input`:

```
items.tools.agent_toolset_20260401.configs.web_fetch.url_sources.user_input
```